**When to set up visibility in Claude Enterprise**

Visibility, meaning the Compliance API, OpenTelemetry export and retention settings in Claude Enterprise, belongs in place before members get access to Claude. The reason lies in how records work: answers to later questions can come only from records that were being kept at the time. If members start working first and recording is turned on afterward, the stretch between first access and the day recording begins has no content record behind it.